**Q: An unlink through the Claude API failed with 503 three days ago and nobody noticed. I'll just resend it, right?**

Not after three days. A `503` from Linked billing's `POST /v1/user_profiles/{id}/unlink` (Claude Platform OAuth, beta) may have ended only some connections. Repeating the call with backoff works within a day of the first request, and it also ends any connection that the customer created in the meantime. Past that day, a repeat can return `200` with an empty list while the leftovers keep OAuth tokens or billing access.

Send a revocation request to `auth.claude.com`, using your app's client authentication, for each `connection_id` that you had stored before the failed call. This works at any time, ends what remains, and leaves a newer connection alone.